**The `system.message` event in Managed Agents**

`system.message` is an event that appends system-level guidance to a Claude Managed Agents session (beta) after the session has started. It works only on models that support it. The event adds guidance and does not replace the agent's configured `system` field, which is fixed for the session's lifetime. That field is named `System` in the C# and Go SDKs and `system_` in the Ruby SDK.